**Confirming that Code Review setup worked**

To check a fresh setup of Claude Code's Code Review, use a test pull request in a GitHub repository that was added during setup, and make sure the pull request is ready for review. A repository whose timing was changed to **Manual (@claude review)** needs one more action, since its reviews run on request: a comment reading `@claude review` on the pull request starts the first one. The sign of success, expected within a few minutes, is a check run named **Claude Code Review**.